Enterprise Frontier Safeguards (EFS, in beta) runs in a new Claude Platform organization when a company has both a Business Associate Agreement (BAA) and Legacy Zero Data Retention (ZDR). The company contacts its Anthropic account team about that organization before accepting the terms. Workloads with protected health information (PHI) go elsewhere. If BAA coverage relies on Legacy ZDR, they run in the Legacy ZDR workspace, in an organization without the no-PHI record, which is Anthropic's record that an organization doesn't process PHI. Otherwise they run in a separate organization with HIPAA readiness turned on.